**We ran static analysis on our COBOL and have a full call graph. Doesn't that cover the dependencies?**

It leaves out the risky ones, according to Anthropic's article on COBOL modernization. Implicit dependencies, such as shared data structures, file operations that couple modules, and initialization sequences that affect runtime behavior, don't show up in static analysis. They stay hidden because they involve data shared through files, databases or global state. Anthropic says these relationships are exactly what makes COBOL modernization risky. That is its case for AI-driven automated discovery, a mapping that goes beyond simple call graphs: it finds the hidden relationships before they cause problems during migration.